An advisor who wants to check the calendar events and meetings tied to a client, look up or create a task, or track opportunities across the pipeline can do so from inside Claude. The same goes for searching and updating contacts, reviewing and adding notes, and managing projects and workflow templates. These abilities come from the Wealthbox connector in the Claude marketplace, which draws on data in the Wealthbox CRM.